**Chronology Builder, Deposition Prep and Brief Section Drafter**

Chronology Builder, Deposition Prep and Brief Section Drafter are agents in the `litigation-legal` plugin of Anthropic's Claude for Legal repository. Chronology Builder builds or updates a chronology from declared sources and uploads. Deposition Prep builds a deposition outline tied to case theory, with documents and impeachment. Brief Section Drafter drafts a brief section in house style, consistent with case theory. In the same order, the commands are:

```
/litigation-legal:chronology
/litigation-legal:deposition-prep
/litigation-legal:brief-section-drafter
```